# Code review: a crontab entry for a nightly Agent SDK reviewer

A teammate proposes this entry for `scheduled_review.py`, the Python Claude Agent SDK repository reviewer from the Claude Cookbook, installed in `/srv/reviewer`:

```
0 2 * * * cd /srv/reviewer && ANTHROPIC_API_KEY=your_key_here .venv/bin/python scheduled_review.py /path/to/your/repo >> review.log
```

**The key is exposed.** Anyone who can list the crontab can read it. Move it to an environment file, created empty and restricted first with `touch /srv/reviewer/reviewer.env && chmod 600 /srv/reviewer/reviewer.env`.

**The environment is incomplete.** Cron supplies almost no variables and strips `PATH` to a minimum. The file should hold `export PATH=/usr/local/bin:$PATH` and `export ANTHROPIC_API_KEY=your_key_here`. Without `export`, a sourced `KEY=value` line is only a shell variable, and Python never sees it.

**Nothing prevents overlap.** Wrap the command in `flock -n -E 99 .review.lock`. The `-n` flag skips an invocation while the previous one still holds the lock, and `-E 99` gives the skip a distinct exit code so it is not mistaken for a failure. Linux hosts get `flock` from util-linux. It is absent from macOS by default, where Homebrew's `flock` formula provides it.

**Failures leave no exit status in the log.** Add a tail that records it, and name the log by absolute path in both redirects.

The corrected entry, nightly at 02:00:

```
0 2 * * * cd /srv/reviewer && . ./reviewer.env && flock -n -E 99 .review.lock .venv/bin/python scheduled_review.py /path/to/your/repo >> /srv/reviewer/review.log 2>&1 || echo "REVIEW-RUN-EXIT: $?" >> /srv/reviewer/review.log
```

A skipped night now logs `REVIEW-RUN-EXIT: 99`. One skip is ordinary overlap, and repeated skips show that runs are outlasting the schedule. Findings quote repository content, so `review.log` needs the same handling as the repository under review, along with the rotation that other service logs get.